Diego maintains his company's search MCP server, which every Claude Code user receives through the `managedMcpServers` managed setting (v2.1.259 or later). He wants one session to use a staging build, and later a session without the company's provided servers, and he can't edit the policy.

His company hasn't deployed `managed-mcp.json`, so the per-run flags keep their meaning. Passing a server with `--mcp-config` under the same name replaces the provided one for that run. The replacement is checked against `allowedMcpServers`, unlike the provided server, so the allowlist must permit his staging build. Adding `--strict-mcp-config` leaves out provided servers along with every other configured server.

Were a readable, parseable `managed-mcp.json` deployed, exclusive control would apply. On a workstation, `--mcp-config` makes Claude Code exit with `You cannot dynamically configure MCP servers when an enterprise MCP config is present`, and `--strict-mcp-config` exits at startup on workstations and in cloud sessions alike.